While building a market-research assistant on Amazon Bedrock, a developer follows a general Claude Managed Agents guide step by step. The guide covers web search in the agent's built-in tools, so she names it in the agent toolset's `configs`. Amazon Bedrock answers with a 400 error.

The cause is that the general Claude Managed Agents guides describe the Claude API. Claude Managed Agents on Amazon Bedrock, a beta that AWS operates, departs from them in several places, so each guide needs checking against the Bedrock differences before she follows it.

Web search and web fetch are unavailable on Amazon Bedrock, and naming either in `configs` returns a 400 error even when the aim is to turn it off. Bedrock also has no environments API, no Skills API and no Files API. MCP servers there are AgentCore Gateways, identified by ARN in place of a URL.